A furniture assembly assistant has the API hold each chat so that follow-up requests carry only the new messages. Customers often ask a question, spend twenty minutes attaching table legs, and then come back with another. The developer needs to know whether the stored chat will still be there.

The feature in use is message threads, in beta on the Messages API, and it has two time limits. An application should plan for a thread to expire 5 minutes after the last response that the API stored. The API also deletes every thread no more than 1 hour after its last use.

The 5-minute figure is the one to design around, since the 1-hour figure is an upper bound on deletion. After a twenty-minute pause, the app should expect the thread to have expired. Threads are best-effort, so the app keeps the whole conversation and can send the full history when the customer returns.